**We still use the old `functions` array rather than `tools`. Does Claude handle it through the OpenAI SDK, and is schema checking any different?**

Both forms get the same treatment in Claude's OpenAI SDK compatibility layer. For `functions[n]` and for `tools[n].function`, the `name`, `description` and `parameters` fields are fully supported, and `strict` is ignored. Because `strict` does nothing, the JSON arguments of a tool call are not guaranteed to follow the schema you supplied, whichever array you use. For strict schema validation, use structured outputs with the native Claude API. Separately, OpenAI has deprecated `functions` and recommends `tools`, which is a reason to migrate, though the move won't add enforcement on Claude through this layer.